**An attendance-entry agent on Bedrock gets a 400 after a model swap**

Each morning, a school district's agent keys attendance into desktop software by clicking and typing. It ran on Claude Haiku 5.5 through Amazon Bedrock with the `computer_20251124` tool. The developer switched the model to Claude Sonnet 5.6, changed nothing else, and now gets a 400 error.

The tool version is the problem. Claude Sonnet 5.6 supports computer use through the `computer_toolset_20260801` toolset and rejects every earlier tool version with a 400 error. On Amazon Bedrock, Claude Haiku 5.5 and Claude Sonnet 5.5 accept `computer_20251124`, so Bedrock code coming from either model is affected.

The fix starts with putting the toolset in place of the old tool and removing that tool's beta header. The request and agent loop also need updating, because Claude can send several actions in one turn with the toolset.